### Pending, failed, or needing authentication in `/mcp`

A remote Model Context Protocol (MCP) server listed as pending in `/mcp` after losing its connection partway through an interactive Claude Code session is being reconnected. Five attempts is the limit for this first round. Should none of them work, the status changes to failed, and the fix is to reconnect the server from the same panel. A server that requires authorizing again is instead labeled as needing authentication. These status changes come from Claude Code's automatic reconnection feature.